A procurement manager at a utility has to defend a cost assumption in front of her board. She wants an answer she can trace to a named report and a date, and she does not want to learn a query syntax to get it.

With Ask Analytics, Rystad Energy's connector for Claude, she types her question in ordinary language. Claude then finds the Rystad documents most relevant to it and gives their dates and references. According to the connector's listing on the Claude marketplace, the result is that answers are grounded in Rystad analysis "rather than general web content." The dates and references give her what she needs to cite the report in her board paper. Access requires an active Rystad Energy subscription with the Ask Analytics entitlement.